`POST /v1/organizations/rbac_groups/{rbac_group_id}/members` adds a person to a group in a Claude Enterprise (claude.ai) organization through the Admin API. A `GET` on that same path reads who is in the group. Removal uses a longer path that ends in the person's ID: `DELETE /v1/organizations/rbac_groups/{rbac_group_id}/members/{user_id}`. Claude Console organizations do not have these group endpoints.